**Managed settings in Claude Code**

Managed settings are the Claude Code settings that an organization deploys to every developer's machine. Claude Code ranks them above all other settings levels. A value in a user, project, or local settings file cannot override a managed value, and neither can one passed with `--settings`. The rule has a narrow carve-out: for a few security-sensitive exceptions, a stricter value coming from a lower level still counts.